Anthropic programs such as the Cyber Verification Program make user profiles required when an end customer uses the program through your platform. A user profile is the Claude Platform record that lets Anthropic tell that customer's Claude API requests apart from yours and other customers'. The approval for the program belongs to the end customer who received it. It does not belong to your platform.